Estate agents using a property-listing tool written in Go paste in a few notes about a house and then stare at a blank box until Claude's whole description is ready. The developer wants the text to arrive piece by piece.

The Claude API Go SDK handles this with streaming. Calling `client.Messages.NewStreaming` starts the request and returns a stream object, from which the program reads events as the reply arrives. Its first argument is a context, and its second is an `anthropic.MessageNewParams` value carrying `Model`, `MaxTokens` and `Messages`:

```go
stream := client.Messages.NewStreaming(context.Background(), anthropic.MessageNewParams{
    Model:     "claude-opus-5-6",
    MaxTokens: 64000,
    Messages: []anthropic.MessageParam{
        anthropic.NewUserMessage(anthropic.NewTextBlock("Describe a two-bedroom cottage with a garden")),
    },
})
defer stream.Close()
```

Here `anthropic.NewTextBlock` wraps the prompt text, and `anthropic.NewUserMessage` turns that block into a user message.